**Paragraph or list for multi-step instructions to Claude?**

*My task has steps that must all happen, in a fixed order. Should I describe them in a paragraph or break them out?*

Break them out. When the order or completeness of steps matters, give the instructions as sequential steps in a numbered list or bullet points. This guidance applies to current Claude models, including Claude 4.6 and later models and Claude Haiku 4.5. A prompt in that form might read:

```text
1. Read the bug report.
2. Summarize the problem in two sentences.
3. List the likely causes.
4. Propose one fix.
```

Either condition is enough reason to use a list: steps that need a sequence, or steps that must all be completed.